More than 600,000 real app screens, along with the skills an AI agent needs to use them, is what one Claude marketplace plugin says it provides. That plugin is Mobbin. The figure, written as "600,000+", is the claim made in the plugin's own listing, which can be found at claude.com/marketplace/plugins/mobbin. Its pitch pairs the screens with skills, so the agent gets both the material and a way to apply it.